**Any harm in declaring 1M on every model, just in case?**

*I figured Claude Desktop on third-party (3P) would fall back gracefully if a model can't handle it.*

Don't count on that. If an `inferenceModels` entry declares a larger context window (through `supports1m` and `prefer1m`, or through `behavesAs`) than the model accepts, requests that go past the model's real limit fail at your provider. When sessions run through a gateway, the session compacts after such a failure only if the gateway passes the provider's too-long error along unchanged. Declare the larger window solely for models that accept the larger requests.